`modelcontextprotocol/progressive-disclosure-wg` is a GitHub repository that serves as the incubation space for the MCP Progressive Disclosure Working Group. It lives at https://github.com/modelcontextprotocol/progressive-disclosure-wg. The group behind it explores how Model Context Protocol primitives (tools, resources, prompts and tasks) might be organized beyond the flat lists that the protocol maintains.